**Paging through lists in the Linear GraphQL API**

*Q: How do I get the next batch of issues from Linear, and how many can I pull at once?*

Every list field in the Linear GraphQL API is a "connection," according to the linear-api skill's reference in anthropics/claude-tag-plugins. A connection accepts `first`/`after` (or `last`/`before`), `orderBy` and `filter`, and returns `nodes` plus `pageInfo { hasNextPage endCursor }`. On `issues`, `first` sets the page size, up to a maximum of 250. To fetch the next page, pass the value of `pageInfo.endCursor` as `after`. `orderBy` takes `createdAt` or `updatedAt`, and an `includeArchived` argument is also available.

```graphql
issues(
  first: 50
  after: "cursor"
  orderBy: updatedAt
  includeArchived: false
) { nodes { ... } pageInfo { hasNextPage endCursor } }
```